**One set of field names for both shell tools**

A Claude Code `PreToolUse` hook that already parses Bash calls can read the same field names for the other shell tool. A command like `Get-ChildItem -Recurse` arrives in `tool_input.command`, and an explanation such as `"List files recursively"` may arrive in the optional `description`. The optional `timeout` is a number of milliseconds, and `run_in_background` is a boolean that says whether the command runs in the background. This Bash-matching input belongs to the `PowerShell` tool, on platforms where that tool is available.